A harness detours one turn to a Claude model that doesn't run the prefix check, gives it a different `system` prompt or different `tools`, and restores the originals when the conversation comes back. Because the return reverses the change, the preserved-thinking diff tooling can let this round trip through. Recognition of the non-checking model relies on its Claude API ID. The script with this behavior is `prefix_diff.py`.